Marek maintains a helpdesk agent written with the Python Claude Agent SDK. His ticket function accepts only three priority values, yet his schema `{"priority": str}` has no place to list them. He checks the string inside the function instead.

The constraint can go into the schema. The `@tool` decorator, which defines a custom tool that Claude can call, also accepts a full JSON Schema dict directly. That form is meant for cases the simple name-to-type dict does not cover: enums, ranges, optional fields, or nested objects.

```python
@tool(
    "create_ticket",
    "Create a helpdesk ticket",
    {
        "type": "object",
        "properties": {
            "title": {"type": "string"},
            "priority": {"type": "string", "enum": ["low", "normal", "high"]},
        },
        "required": ["title", "priority"],
    },
)
async def create_ticket(args: dict[str, Any]) -> dict[str, Any]:
    return {"content": [{"type": "text", "text": "Ticket created"}]}
```

The handler, the async function under the decorator, receives the validated arguments when Claude calls the tool.